**Version requirement before deploying `remoteFileDownloads`**

`remoteFileDownloads`, the Claude Desktop key for downloads from SSH hosts and WSL Code sessions, should be deployed through device management only after every device is updated to Claude Desktop 5.1231.0 or later. Updating is the first step of the rollout. On earlier versions for Windows and Linux, a profile or policy that contains this key can turn off other settings, including the inference provider or bootstrap keys. Earlier versions also don't read the value.